Hana's incident server lets each subscriber pass its own options, and she expected the SDK to apply them automatically. Every subscriber receives every incident, unchanged.

In the non-normative SDK guidance of SEP-3415, the MCP Events Extension (created 2026-10-05, status Final), argument semantics are author-defined, so the SDK cannot evaluate them generically. For broadcast emit (an event sent without naming a subscription), the author supplies two hooks, shown here in Python:

```python
@server.event(name="incident.created", ...)
class IncidentCreated:
    @staticmethod
    def match(ctx: Context, event: Event, arguments: dict) -> bool:
        sev = arguments.get("severity")
        return sev is None or event.data["severity"] == sev

    @staticmethod
    def transform(ctx: Context, event: Event, arguments: dict) -> Event:
        if arguments.get("redact_pii"):
            return event.replace(data={**event.data, "reporter": None})
        return event
```

`match` decides whether a subscription receives the event; without it, all subscriptions for that name do. `transform` shapes the payload, for example applying `redact_pii` or expanding or thinning it per an `expand` argument; without it, the event is delivered as emitted. `ctx` carries the subscription's principal and request metadata.